Console tracing of the Anthropic Go SDK draws on four OpenTelemetry packages, one per job. Printing spans takes the exporter in `go.opentelemetry.io/otel/exporters/stdout/stdouttrace`. Building a tracer provider takes `go.opentelemetry.io/otel/sdk/trace`, aliased as `sdktrace`. The trace context propagator lives in `go.opentelemetry.io/otel/propagation`, and registering the provider and propagator globally is done through `go.opentelemetry.io/otel`.

```go
import (
    "go.opentelemetry.io/otel"
    "go.opentelemetry.io/otel/exporters/stdout/stdouttrace"
    "go.opentelemetry.io/otel/propagation"
    sdktrace "go.opentelemetry.io/otel/sdk/trace"
)
```